**Login directions hidden in an error response**

Grace's support-ticket MCP server publishes nothing at a well-known path. It points to its protected-resource metadata, the RFC 9728 document naming its authorization server, only in the `WWW-Authenticate` header of a `401`. Agents using Claude for Outlook through an LLM gateway select "Connect" and sign-in goes nowhere.

The Claude for M365 add-ins on third-party platforms call connectors from the browser, so this design has an extra CORS rule. A server that names its metadata only in that header of a `401`, and not at a well-known path, must also list the header in `Access-Control-Expose-Headers`:

```
Access-Control-Expose-Headers: WWW-Authenticate
```

The address inside the header must be on the MCP server's own origin, or the add-in ignores it. Grace also confirms that the `401` carries `Access-Control-Allow-Origin`, which every response needs, errors included.